**Prompts first, detailed checks later**

An author drafting the first test cases for an Agent Skill can skip pass/fail criteria entirely. What is needed at the start is a realistic prompt for each case and a plain description of the expected output. After running those cases once and looking at the results, the author goes back and writes the detailed checks. In Agent Skills evals, these later checks are called assertions.